**Changing one tag and removing another in a single request**

At a translation agency, Noor tags each agent job in her self-hosted environment with a reviewer and a temporary "rush" marker. Her home-made routine keeps a full copy of every job's tags and resends the whole set on each change.

That copy is unnecessary with Update Work Item, the beta Claude API endpoint `POST /v1/environments/{environment_id}/work/{work_id}`. A work item is one unit of work in a self-hosted environment, and the endpoint's `metadata` body parameter, a map of strings, is a patch. Giving a key a string value upserts it, meaning the key is created or overwritten. Giving a key null deletes it. Leaving out the `metadata` field preserves the existing metadata.

This body sets the reviewer and removes the marker:

```json
{
  "metadata": {
    "reviewer": "noor",
    "rush": null
  }
}
```